The clinical-trial-protocol skill in Anthropic's anthropics/healthcare repository separates two kinds of withdrawal of consent. In partial withdrawal, the participant withdraws from the intervention but continues follow-up visits. In complete withdrawal, no further data are collected. The protocol should clarify, per the informed consent, whether previously collected data may be used. When a participant dies, the skill specifies documenting the date and cause, from a death certificate or medical records if possible, and reporting all deaths as serious adverse events (SAEs).